**Q: Tiny CSV: it began and finished within a single click. Do I send both the start and completion events on that result?**

Send only `download_completed`. The Claude API's browser use tool (`browser_toolset_20260801`) allows at most one entry for each `download_id` (the identifier you assign to a download) in a single `browser_state` block. A download that starts and finishes during the same call therefore skips `download_started`.

```json
"state_changes": [
  { "type": "download_completed", "download_id": "dl-3", "url": "https://example.com/pricing/price-list.csv" }
]
```

A related rule applies to slow files. The `state_changes` array is not an inventory of downloads in progress, so each event is reported once. A download that is still running needs no entry on the results between its start and its end, unlike `tabs`, which is always listed in full.